Inspecting all connections is the alternative to exempting the tunnel client when a forward proxy intercepts TLS for the Claude Enterprise MCP tunnel stack. Under this choice the forward proxy can read both tokens, meaning the connect token and the setup token. It can also send its own requests to your MCP servers.